In Anthropic's financial-services GitHub repository, the model-builder plugin's lbo-model skill lists cash flow checks for an LBO (Leveraged Buyout) model that has a cash flow statement. The statement must start with the correct income figure, non-cash items must be added or subtracted appropriately, working capital changes must carry correct signs, and Ending Cash = Beginning Cash + Net Cash Flow must hold. For supporting schedules, the checklist requires that roll-forward schedules balance as Beginning + Changes = Ending and that schedules link correctly to the main statements.